A fantasy-football app on Claude Sonnet 5.5 pulls stats for every player on a roster. The lookups usually go out together, but occasionally they arrive one at a time and the page stalls.

Claude's latest models already have a high success rate at parallel tool calling unprompted, and a prompt can lift it to about 100 percent. This excerpt of Anthropic's sample shows the main rules:

```text
<use_parallel_tool_calls>
If you intend to call multiple tools and there are no dependencies between the tool
calls, make all of the independent tool calls in parallel. However, if some tool calls
depend on previous calls to inform dependent values like the parameters, do NOT call
these tools in parallel and instead call them sequentially. Never use placeholders or
guess missing parameters in tool calls.
</use_parallel_tool_calls>
```

Player lookups run together, while a call needing an ID from an earlier result waits for it.